A newsroom shares one Azure Kubernetes Service (AKS) cluster among several teams. The developer of its headline-suggestion tool wants her own service account, `claude-inference` in the `inference` namespace, to be the one trusted by the Azure identity that calls Claude.

Entra Workload Identity handles this with a federated credential on the user-assigned managed identity. The credential trusts the cluster's OpenID Connect (OIDC) issuer for one specific service account, named in `--subject` as `system:serviceaccount:<namespace>:<service-account>`.

```bash
az identity federated-credential create \
  --resource-group <RESOURCE_GROUP> \
  --identity-name claude-inference-identity \
  --name claude-inference-aks \
  --issuer "$AKS_OIDC_ISSUER" \
  --subject system:serviceaccount:inference:claude-inference \
  --audience api://AzureADTokenExchange
```

`AKS_OIDC_ISSUER` holds the cluster's issuer URL, read with `az aks show` and `--query oidcIssuerProfile.issuerUrl`. Her pod redeems its projected service account token for a Microsoft Entra token, then exchanges that for an Anthropic access token through Workload Identity Federation.